OpenTelemetry support on Claude Platform traces Messages API requests, tool uses and Managed Agents sessions with OpenTelemetry spans. It has two parts. In API tracing, the Claude API sends spans to your observability platform for each model request and tool use that it runs. In SDK tracing, the Anthropic SDK emits spans in your application for each request it sends and each tool its tool runner runs.